One call versus three operations is the arithmetic behind creating a portfolio from scratch for each meeting prep. Copying an earlier prep's portfolio means a clone, a rename and an update, and the rename is unavoidable because the clone tools choose their own names while the prep needs its dated one. The account structure that a clone preserves gains little, since the next step re-keys the current holdings and resolves each position again. For those reasons the `/pre-meeting` skill of Anthropic's Claude for Financial Advisors plugin builds fresh in the analytics platform, such as BlackRock Advisor Center.